Was maintenance planned, what is baseline behavior, and what does this service actually do? When a security alert fires at Anthropic, Claude can look for the first answer in Slack discussions, the second in the data warehouse and the third in code repositories. External security platforms would never be able to reach this institutional knowledge, Anthropic says. The company names such internal context as the real differentiator of CLUE (Claude Looks Up Evidence), its detection and response platform.